In the Anthropic Go SDK, `client.Organization.Analytics.Users.List` returns user activity analytics for an organization. It accepts a `context.Context` followed by an `anthropic.OrganizationAnalyticsUserListParams` query, and it maps to GET `/v1/organizations/analytics/users`. The first return value is a `*pagination.PageCursor[anthropic.AnalyticsUserActivity]`, a page of `AnalyticsUserActivity` items, and the second is an `error`.

```go
client.Organization.Analytics.Users.List(
	ctx context.Context,
	query anthropic.OrganizationAnalyticsUserListParams,
) (*pagination.PageCursor[anthropic.AnalyticsUserActivity], error)
```